# The boundaries of zero data retention on the Claude API

Zero data retention (ZDR) makes a specific promise: once the Claude API has returned its response, the customer's prompts and Claude's responses are not stored at rest, except where needed to comply with law or combat misuse. HIPAA readiness, a different arrangement, allows data to be retained under safeguards that protect PHI (protected health information). The two arrangements cover different sets of features.

Three boundaries limit what ZDR covers. The second and third are described here for Legacy ZDR, the name that distinguishes the original arrangement from Enterprise Frontier Safeguards (EFS ZDR), which is in beta.

**Law and safety.** Anthropic may keep data where the law requires it or where its automated trust and safety systems have flagged it. The inputs and outputs of a flagged chat or session may be retained for up to 2 years. This applies under ZDR and under HIPAA arrangements alike.

**Technical data.** Anthropic's feature eligibility table rates some features "Yes (qualified)". An organization with Legacy ZDR can use them. They keep a minimal, documented set of technical data, and that set excludes your prompts and Claude's outputs.

**Stateful features.** Features rated "No" for Legacy ZDR are fundamentally stateful. The Batch API stores your jobs, the Files API stores your files, and code execution runs in persistent containers. A request to such a feature is not blocked unless the eligibility table says otherwise. By sending it, you choose to step outside Legacy ZDR for that specific data, which is then retained according to the feature's documented policy.